**Which crashes does Claude Code actually count toward its fullscreen fallback, and does the tally ever go back to zero?**

Only some sessions are eligible. Claude Code records a failed start (a crash before the session has started successfully) when the session began in fullscreen rendering for one of three reasons: your `tui` setting selects it, you accepted the startup dialog, or Claude Code starts you in fullscreen by default. A session launched with `CLAUDE_CODE_NO_FLICKER=1` isn't counted.

The tally is kept per Claude Code version, and any successful fullscreen start resets it. A successful start means the first frame was drawn and the session then stayed up for 10 seconds or was ended with `/exit`, Ctrl+C, or Ctrl+D. Fullscreen rendering is a research preview.